**`next_page` and `page` on List External Storage**

`next_page` is a response field of the Claude API's beta List External Storage endpoint (`GET /v1/organizations/external_storage`), and `page` is the matching optional query parameter. `next_page` holds an opaque cursor, a string that marks where the following page begins. The client sends that string back as `?page=` to fetch the next page. A null `next_page` means no more results exist.

```
GET /v1/organizations/external_storage?page=<next_page value>
```